`catalyst-calendar`, a skill in Anthropic's anthropics/financial-services repository, tells Claude to generate a forward-looking preview each week in three parts. The first covers this week's key events: earnings get the consensus EPS, the team's own estimate and a key focus metric; other events get why they matter for specific stocks; macro releases get expectations and positioning. An early heads-up on next week and a part on position implications follow.

```
1. [Day]: [Company] Q[X] earnings — consensus [$X EPS], our estimate [$X], key focus: [metric]
2. [Day]: [Event] — why it matters for [stocks]
3. [Day]: [Macro release] — expectations and positioning
```